**Debugging "tool_use ids were found without tool_result blocks immediately after": where to start?**

Start with the formatting of your tool results, which is what this Claude API error calls for checking. A `tool_use` block is Claude's tool call and a `tool_result` block is your answer to it. Walk through the messages you sent and confirm these points:

- The `user` message with the results directly follows the assistant's tool use message, with nothing between them.
- Every `tool_use` block has a `tool_result`, including calls whose tool failed.
- Each `tool_use_id` equals the `id` of the block it answers.
- The `tool_result` blocks come first in the `content` array, ahead of any text.